# Test plan for a wrapper that seeds Managed Agents sessions

This plan covers a helper that calls session creation in Claude Managed Agents (beta) with `initial_events`, the optional array of events delivered to a session as it is created. The array is processed in order, holds at most 50 events, and takes only two types: `user.message` and `user.define_outcome`.

**Accepted inputs**

| Input | Expected result |
| --- | --- |
| One `user.message` | The session is created in `running` status, and no follow-up request is needed |
| An empty list | Same behavior as leaving the field out |

**Inputs with a defined error status**

| Input | Status |
| --- | --- |
| Two or more `user.define_outcome` events | 400 |
| A `user.define_outcome` event lacking a `rubric` | 400 |
| 101 file-sourced `document` blocks, counted over the entire list | 400 |
| A request body larger than 32 MB | 413 |

**Event types that must be refused**

- `user.tool_confirmation`, `user.tool_result` and `user.custom_tool_result` answer an agent turn, and none has happened at creation.
- `user.interrupt` stops a turn, and there is nothing to stop.
- `system.message` is allowed in a scheduled deployment's `initial_events` but not in a session's.

**Atomicity check.** Send three valid messages followed by one invalid event. The whole request should fail, and no session should exist afterwards, because validation is all-or-nothing.

**Persistence check.** After a successful call, every seeded event should already be stored in list order with a server-assigned ID. Validation and storage finish before the create response returns, and each event follows the same content rules as the send events endpoint.